Orbit by Postman API and MCP Server, a plugin in the Claude marketplace, includes two components. The first is named Orbit, and it connects to `mcp.buildwithorbit.ai`. The second is named `discover`, and it discovers APIs using what the listing calls Orbit's agent-friendly search. These are the two items that appear under the plugin's "What's included" heading.